**Access to self-hosted Claude Managed Agents**

Self-hosted Claude Managed Agents, the form of Claude Managed Agents in which you run the server, has two routes to access. A new request goes to your Anthropic account team. For a member of a Claude Console organization that has access already, the route is shorter: sign in to the Claude Console at https://platform.claude.com and switch to that organization.